A fragrance brand's social media lead knows that her ad needs a beginning, a turn and an ending, but she wants to see what those look like on screen. The QuickDesign skill's narrative-arc reference illustrates three kinds of arc with an example editorial perfume promo, each running open, reveal, close across three segments.

- **Gaze arc:** the subject looks off-camera, brand-side, then slowly turns to lock eyes with the lens, then holds the gaze with a slight smile.
- **Prop interaction:** a crystal sits between the teeth in stillness; she bites down, it cracks and she chews the fragments; the mouth is empty, with a slow swallow and faint smile.
- **Product arc:** no bottle and a neutral pose; the bottle enters frame from below, near the lips; the bottle is held at the chest with the label readable.

The skill says to pick one arc and have every prompt's action line advance it.